**A blocked request that repeats every few minutes**

A firewall operator at a shipyard sees denied requests to `downloads.claude.ai` again and again from machines that were set up with the offline installer. Nobody has reported a fault, and she needs to know whether something is about to break.

The traffic fits the model catalog fetch in Claude Desktop on third-party (3P). The catalog is a signed list that labels the model picker. The app fetches it from `downloads.claude.ai` at launch and then every 5 to 15 minutes, including on devices installed with the offline installer.

The app doesn't need the catalog to run, and a blocked catalog request affects nothing else. While it is unreachable, sessions still start, and the model picker keeps the names and effort options that the app last fetched or shipped with. Organizations that don't use the Enterprise Admin Console can turn the fetch off or use a mirror.